Code that already parses blocks from the claude.ai chat-messages endpoint can switch on the same discriminator values when it reads local session transcripts from the Claude Compliance API. It should not expect `integration_name` or `mcp_server_url` on tool blocks, since local session messages omit both, and it should read the `truncated` boolean that text blocks carry. In the `content` array returned by `GET /v1/compliance/apps/sessions/local/{local_session_id}/messages`, the discriminator is the `type` field, with the values `text`, `tool_use` and `tool_result`.